The net sales tables in the sample output of the Claude Cookbook recipe "Using Haiku as a sub-agent" set Apple's current quarter beside the same quarter of the prior year. Claude Haiku 5.5 produced them in Markdown with `$ Change` and `% Change` columns. For example, the Q3 FY2023 total row reads $81,797 million against $82,959 million, a change of $(1,162) million or (1.4%). Separate year-to-date tables follow, covering nine months in the Q3 FY2023 report and six months in the Q2 FY2023 report.